An engineering manager assumed that putting a new hire in both the platform team's and the data team's directory groups would let her use both teams' models in Claude Code. The platform model works, but the data team's does not.

Their company routes Claude Code through Claude apps gateway on AWS, where policies under `managed.policies` in `gateway.yaml` pin each identity provider group to its team's model ids. By default the gateway applies the first policy that matches. With `team-platform` listed above `team-data`, a developer in only those two groups receives the `team-platform` policy and cannot use `data-claude-opus-4-8`.

The fix is a separate group for the pair, such as `team-platform-and-data`, with its own policy placed above both team policies and allowing `platform-claude-opus-4-8` and `data-claude-opus-4-8`. If the new hire is already signed in, she runs `/login` again or waits for the next silent refresh.